Claude Opus 4.8 lowered the minimum cacheable prompt length to 1,024 tokens, according to Anthropic's changelog. The minimum cacheable prompt length is the shortest a prompt can be and still qualify for caching. On `claude-opus-4-8`, a prompt of 1,024 tokens meets that threshold, while a shorter prompt falls below it. The change is listed among the model's notes for developers.